Each corporate customer of an event-ticketing vendor chooses where its copy of the vendor's chat assistant runs. To cope, a developer has started a lookup table with one row per cloud, expecting Claude Fable 5 to have a different name everywhere.

Most of those rows would hold the same value. The plain model ID `claude-fable-5`, with no prefix, selects Claude Fable 5 on five platforms:

- Claude API
- Claude Platform on AWS
- Microsoft Foundry
- Claude Models on Google Cloud (Google managed)
- Claude Models on Google Cloud (Anthropic managed)

The table can therefore shrink to one default and two overrides, both for Bedrock: `anthropic.claude-fable-5` on Amazon Bedrock and `global.anthropic.claude-fable-5` on Amazon Bedrock (bedrock-runtime). A customer on either Google Cloud option, or one on Microsoft Foundry, gets the default string.